**Q:** `openshell status` returned exit code 0, so my gateway is good to go for the claude-quickstarts OpenShell demo, yes?

**A:** Not necessarily. `openshell status` exits 0 even with no gateway configured, so it is not a valid check. Confirm instead that `openshell sandbox list` succeeds. Beyond the usual host checks for the Managed Agents self-hosted sandbox demos, `openshell/` also needs Docker 28 or later and `openshell --version` printing 0.1.x, since 0.0.x has a different CLI.

If `openshell` is missing, the demo's README has a pinned install command. The `CLAUDE.md` runbook tells Claude to ask the user before running it, because it installs a system package and starts the gateway as a user service.